**Q: My generic wrapper appends `.asResponse()` to whatever the Anthropic TypeScript SDK returns. It breaks on two helpers. Bug?**

No, that is expected. `.asResponse()`, which returns the raw `fetch()` `Response`, is a method of `APIPromise`, the promise type that most SDK methods return. Helpers such as `client.messages.stream()` and `client.beta.messages.toolRunner()` don't return an `APIPromise`, so you can't call it on them.

Your wrapper needs a different route for each one:

* **`client.messages.stream()`:** The stream has its own `.withResponse()`. Call it on the stream to read the response headers.
* **`client.beta.messages.toolRunner()`:** Use SDK middleware to get at the headers.

Ordinary calls such as `client.messages.create()` can keep using `.asResponse()` as they do now.